Screening deals, running due diligence, building investment committee (IC) memos, and tracking the performance of a portfolio are the tasks that one Claude plugin is meant to handle for private equity workflows. That plugin is Private Equity, found in the Claude marketplace, whose listing reads: "Screen deals, run due diligence, build IC memos, and track portfolio performance for private equity workflows."